**A projection still sitting in the notes after the run**

The full eval of a Claude app has finished, yet the project notes still show the dollar figure that was forecast beforehand. That figure should be overwritten with what the run actually cost, wherever it appears. The forecast had its own rule before the run: it held only for the number of cases and repetitions in the approved formula, and altering either count called for a new estimate.